An engineer building an in-house automation agent has locked it to one folder and is tempted to leave its internet access open to save time. A colleague suggests the opposite shortcut: block the network, leave the disk alone. Anthropic, writing about Claude Code on October 8, 2025, says neither half is enough, because effective sandboxing requires both filesystem and network isolation. Filesystem isolation limits which directories an agent can access or modify; network isolation limits which servers it can reach. Without network isolation, a compromised agent could exfiltrate sensitive files such as SSH keys. Without filesystem isolation, a compromised agent could easily escape the sandbox and gain network access. Anthropic says that using both techniques together is what lets it provide a safer agentic experience for Claude Code users.